**Questions and answers on the Endor Labs AI Plugins plugin for Claude Code**

*What does the plugin claim to offer?*
Its marketplace listing, titled Endor Labs Agent Kit, says the plugin places application security scanning in the development workflow. The stated aim is that developers "scan, prioritize, and fix security risks" across their software supply chain without leaving their coding environment.

*Which operating systems are supported?*
Windows, Linux, and macOS are all supported, and macOS support covers Intel as well as ARM.

*How does authentication work?*
There are two methods: API key credentials or browser-based OAuth. After the plugin is installed, the prompt "install and authenticate with Endor Labs" gets a user started with their credentials.

*How is the command-line tool set up?*
The Endor Labs CLI is named `endorctl`. Prompting "set up endorctl" in Claude Code installs and configures it.

*What prompt starts a scan?*
Asking Claude Code to "scan this project for vulnerabilities" runs a security scan on the codebase.

*Where do the scan options come from?*
The plugin's setup skill retrieves them from the Endor Labs documentation. Because it fetches the current options, the latest flags and capabilities are available.

*Are multi-tenant or non-interactive cases covered?*
Yes. According to the listing, special handling is included for both multi-tenant environments and non-interactive sessions.